A pull request adds an agent server to the deployment for a concert-ticketing platform, and the template has a field labeled "License of new software." The developer is about to guess from other packages in the repository.

The software is the server for self-hosted Claude Managed Agents, the option in which you run the Managed Agents service and its sandboxes on your own infrastructure. That server, `cma-server`, serves the API, runs the agent loop, and stores agents, sessions and each session's history. The server software is licensed under the "Software License Agreement: Claude Managed Agents Server". The agreement is published at https://www.anthropic.com/legal/self-hosted-managed-agents-license.

The developer enters that exact title in the field and adds the link so that reviewers can read the terms themselves. Access to the download is a separate matter, requested through your Anthropic account team.